**I went looking for an `error` field on `StopHookInput` and found none. Where is the error information?**

It belongs to a different event. The TypeScript Agent SDK has a separate `StopFailure` hook, and its input, `StopFailureHookInput`, is the one with error data. The required `error` field has the type `SDKAssistantMessageError`. Two optional strings can accompany it: `error_details` and `last_assistant_message`. When one callback serves several events, identify this input by `hook_event_name: "StopFailure"`. Unlike `StopHookInput`, it has no `stop_hook_active` field.

```typescript
type StopFailureHookInput = BaseHookInput & {
  hook_event_name: "StopFailure";
  error: SDKAssistantMessageError;
  error_details?: string;
  last_assistant_message?: string;
};
```